Sending Claude just the material that bears on a customer's current question, in place of everything a support bot might ever need, requires a way to find that material per query. The first step is converting your information into vector representations. An embedding model does that conversion, and Voyage AI by MongoDB is one provider of such models. Retrieving dynamically from the vectors for each query is the Retrieval Augmented Generation (RAG) approach.